A furniture retailer's reporting tool makes one call to crunch quarterly sales and a second call to build slides, with glue code in between. On the Claude API, several Agent Skills can share one Messages API request. Skills are folders of instructions, scripts and resources that extend Claude, and they run through the code execution tool. List every Skill in `container.skills`. Pre-built Skills from Anthropic use type `anthropic`, Skills you uploaded use type `custom`, and the two kinds can be mixed. This Python SDK request combines `xlsx`, `pptx` and one custom Skill:

```python
client = anthropic.Anthropic()

response = client.messages.create(
    model="claude-opus-5-6",
    max_tokens=4096,
    container={
        "skills": [
            {"type": "anthropic", "skill_id": "xlsx", "version": "latest"},
            {"type": "anthropic", "skill_id": "pptx", "version": "latest"},
            {
                "type": "custom",
                "skill_id": "skill_01AbCdEfGhIjKlMnOpQrStUv",
                "version": "latest",
            },
        ]
    },
    messages=[
        {"role": "user", "content": "Analyze sales data and create a presentation"}
    ],
    tools=[{"type": "code_execution_20250825", "name": "code_execution"}],
)
```